# Turning off thinking on the Claude API: models, values and platforms

Thinking is the reasoning that a Claude model does before it responds, and the `thinking` request parameter controls it. Some models let a developer switch that up-front reasoning off. Ten model IDs support this:

- `claude-opus-5`
- `claude-opus-4-8`
- `claude-opus-4-7`
- `claude-opus-4-6`
- `claude-opus-4-5-20251101`
- `claude-sonnet-5-5`
- `claude-sonnet-5`
- `claude-sonnet-4-6`
- `claude-haiku-5-5`
- `claude-haiku-4-5-20251001`

The value that turns thinking off differs by model. Claude Opus 5 and Claude Haiku 5.5 use this JSON setting:

```json
"thinking": {"type": "disabled"}
```

Claude Sonnet 5.5 uses a different type:

```json
"thinking": {"type": "between_tools"}
```

On all three of these models, the setting is allowed only when effort, set through `output_config.effort`, is `high` or lower.

The `"between_tools"` type belongs to Claude Sonnet 5.5 alone. Any other model rejects it with a 400 error, for example `"thinking.type.between_tools" is not supported for this model.` The remedy is to choose a thinking type from those that the target model accepts.

Turning off thinking has stable status wherever it is offered: the Claude API, Amazon Bedrock, Amazon Bedrock (bedrock-runtime), Claude Platform on AWS, Claude Models on Google Cloud in both the Anthropic managed and Google managed forms, and Microsoft Foundry. The per-model values and the effort ceiling for Claude Sonnet 5.5, Claude Haiku 5.5 and Claude Opus 5 are the same on each of those platforms. The feature is also eligible for zero data retention (ZDR), although restrictions apply to Covered Models.